Tomasz has reissued his developer key twice, and Claude Code still prints `Failed to authenticate. API Error: 401` when he tests his agency's LLM gateway, the service standing between Claude Code and the model provider. A third reissue may change nothing.

That message means a credential was sent and rejected, but it doesn't have to be his. A gateway rollout also involves a provider credential, which is configured on the gateway and forwarded to the upstream provider. The gateway log says where the rejection happened.

If the logged `401` names `api.anthropic.com` or the provider's endpoint, the gateway reached the upstream. In that case Tomasz's developer key worked, and the provider credential that the gateway holds is wrong or still a placeholder. He should correct it on the gateway.